The List Workspace Members endpoint of the Claude API returns the members of a single Workspace. It is called with the HTTP method GET at this path:

```
GET /v1/organizations/workspaces/{workspace_id}/members
```

The `{workspace_id}` segment is replaced with the ID of the Workspace to inspect. Members come back in an array named `data`, one page at a time, with 20 items per page unless the `limit` query parameter asks for a different number.